An orchestra's ticketing developer decides that Claude in Slack reaches more of a vendor's site than it needs. She edits the entry to cover less, and the response is `503`, the same as when she tried adding something. Her Claude organization stores its data outside the US.

The entry is a domain entry in a Claude Tag Bundle, which also holds credentials, instructions, repositories, and plugins. For organizations with restricted changes, the Claude Tag API (beta, Claude Enterprise organizations only) answers any add or update of a credential or domain entry as a request that adds, even if it narrows or blocks access. Deleting is the available route, since these restrictions don't prevent it, although an organization that uses a customer-managed encryption key (CMEK) can get a `403`. She might be unable to add a narrower entry afterward, so she should weigh that before deleting.